**Why the app shows a code while the browser opens**

On his first day at an architecture studio, Devon launches Claude Desktop, clicks the button on a page titled **Sign in with AWS**, and his browser opens. The app also shows a short code, and he wonders what it is for.

His studio runs Claude Desktop on 3P (third-party) with Amazon Bedrock and has enabled in-app AWS sign-in by setting all four `inferenceBedrockSso*` keys. Clicking the button starts an OAuth device-authorization flow with the OIDC endpoint of the studio's IAM Identity Center, and it opens the AWS access portal in the system browser.

The short code is a verification code. It lets Devon confirm that the prompt in his browser matches the app that requested it. He checks the code, approves in the browser, and the app closes the sign-in page.